Outtake's Recon Agent, an autonomous cyber investigator built on Claude, was reviewed by hand in its early days: every time it ran, the team manually assessed its performance. That meant reading a 30-minute transcript of everything the agent had done, work that Anthropic's July 22, 2026 article describes as brutal and unable to scale. Jack Hayford, engineering lead for Outtake's agent platform, put the cost this way: "In modern agent development, evaluating the output is the most expensive step in the loop."